A substitute covering a geography class needs a plan for tomorrow, but the standards lookup for his state comes back empty. He still gets a lesson. Anthropic's `k12-lesson-plan-creation` skill tells Claude not to halt generation when no Social Studies standard is found in the Learning Commons Knowledge Graph, the connector that supplies academic standards. Instead, Claude is to align the lesson to the most relevant state-specific standard from its training knowledge and add a brief note: "Standard lookup not available for [state/code]." The bracket is filled with the state or code in question. The skill caps `find_standard_statement` at 3 search attempts in total, and the note tells the teacher that the standard did not come from the Knowledge Graph.